**How to request progress updates and detect silent steps with the Claude Python SDK**

This procedure lets an agent loop on the Claude API tell which steps showed the user something. It relies on beta features.

1. Call the beta endpoint with two betas and set the thinking display to `"updates"`. The `tools` and `messages` variables hold your tool definitions and conversation.

```python
response = client.beta.messages.create(
    model="claude-opus-5-6",
    max_tokens=16000,
    betas=[
        "thinking-display-updates-2026-08-18",
        "mid-conversation-system-clear-at-2026-08-21",
    ],
    tools=tools,
    messages=messages,
    thinking={"type": "adaptive", "display": "updates"},
)
```

2. Treat thinking text as user-facing. With `display` set to `"updates"`, each `thinking` block that carries text is a progress update, so print it alongside ordinary text.

3. Record whether the step spoke. Either a non-empty `text` block or a non-empty `thinking` block qualifies:

```python
spoke = False
for block in response.content:
    match block.type:
        case "text" if block.text:
            print(block.text)
            spoke = True
        case "thinking" if block.thinking:
            print(f"[update] {block.thinking}")
            spoke = True
```

4. Update two counters that start at 0: `quiet_steps`, the number of silent steps in a row, and `reminders`, the number of update requests already sent to Claude during the silence.

```python
if spoke:
    quiet_steps = reminders = 0
else:
    quiet_steps += 1
```

Any visible output clears both counters, while a step with none adds one to `quiet_steps`. The application can then ask Claude for an update once that number reaches a threshold.

Keep `display` at `"updates"` for this job. Setting it to `"omitted"` empties every `thinking` block, and the silent-step count comes out wrong.